Cutting cost by operating on history already sent to Claude Sonnet 5.5, whether by snipping it, trimming old tool results or dropping what follows a cache breakpoint, breaks preserved thinking, the Claude API check that a `thinking` block matches its earlier conversation. A strip-and-retry that goes unrecorded and a missing predecessor fall in the same class. None can be worked around, and the only remedy is to end the practice, although secrets, personal data and injected text still have to come out. This class is Tier 4.